One dashboard at a car dealership group blends all traffic from a single Claude API key. The key serves a live chat that answers shoppers and an unattended agent loop that reconciles inventory, both on Claude Sonnet 5.5. The developer wants one number for broken conversations and one fix.

The breaks concern preserved thinking: a replayed `thinking` block stays valid only while the `system` prompt, `tools` and messages before it are unchanged. What changes them is the harness, the code that assembles requests. An interactive chat path and a background agent loop are different harnesses even on one key, so they count as distinct traffic classes. The migration notes both at the start. Each class then gets its own break profile, its own fixes and its own validation, so a clean result on the shopper chat doesn't clear the inventory loop.